**Start-up sequence in VSDK_SkeletonDemo**

VSDK_SkeletonDemo, Zoom's minimal Video SDK sample for Windows, starts up in five steps, as the Zoom plugin for Claude's samples guide shows. It creates the SDK object, initializes it with the Zoom domain, registers a delegate, joins the session, and then runs the Windows message loop. Here `myDelegate` is the app's delegate and `ctx` is a filled `ZoomVideoSDKSessionContext`.

```cpp
IZoomVideoSDK* sdk = CreateZoomVideoSDKObj();

ZoomVideoSDKInitParams params;
params.domain = L"https://zoom.us";
sdk->initialize(params);

sdk->addListener(myDelegate);

sdk->joinSession(ctx);
// then run the Windows message loop
```